**"Link your Claude organization": placement and design**

"Link your Claude organization" is the button that customers click to begin approving your OAuth app for Linked billing, a Claude Platform OAuth beta that bills Claude API requests to the customer's Claude organization. You add it to your own product, in the area where customers manage billing or integrations. There is no design work to start from scratch: Anthropic supplies the HTML, colors and logo ready to copy.